**Certificates**, the list on a Claude Enterprise MCP tunnel's page, is the reference point for auditing the tunnel's certificate authorities (CAs). To use it, first print the CA fingerprint of every install of the tunnel. That covers installs that are stopped and installs that share a cluster or host. Then compare the printed fingerprints with the entries under **Certificates**. Run this comparison after setup and repeat it on a schedule.